**Q: My import script throws away any Claude usage row where an ID comes back null, since that's obviously bad data. Safe?**

It isn't safe, because those rows hold real activity. In the legacy Usage and Cost API for Claude Console organizations, a null identifier has a defined meaning:

- `workspace_id` is `null` for usage and costs attributed to the default workspace.
- `api_key_id` is `null` for usage from playground in the Claude Console, and from the legacy Anthropic Workbench before it. That usage isn't associated with any API key, so the value stays `null` even when you group by that dimension.

Dropping them understates your totals. Keep the rows and give the nulls readable labels in your own tables.